A facilities coordinator admires the task tracker that the marketing team made with Claude. Her own team's jobs move through different stages and need a manager's approval, so the tracker doesn't fit as it stands.

The "Make your own" option on Claude's Explore page handles this. The tracker is an artifact, something made by describing it to Claude, and Explore is where coworkers share artifacts. When the coordinator chooses "Make your own" on the marketing tracker, she gets a private copy. She then tells Claude what's different, in this case the stages and approvals that her team uses. The marketing team can keep using its tracker as is.

If she likes how that coworker builds things, Explore also lets her see what else the same creator has shared.